A settings screen that lets users pick a Claude model needs a list of the available models, and it may want each model's details as well. The Claude API provides both through a `GET` request:

```http
GET /v1/models
```

The API that answers this request, listing available Claude models and their details, is the Models API.